A platform that serves companies through Anthropic's Enterprise Frontier Safeguards (EFS) may move one company's traffic off EFS, take away the eligibility mark that it set for that company, or delete the company's user profile. The profile is what the platform retrieves to read approval status in `programs.efs`. One trigger for shifting traffic is a `rejected` status: Anthropic can withdraw a customer's approval and then refuse that customer's requests in a workspace with EFS on. These actions on traffic, mark and profile fall under ending EFS for a customer, also called offboarding.